The maintainer of a code-review bot moved it from Claude Opus 5 to Claude Opus 5.6, changing only the model name, and now wants the bot to reason at the setting it used before. One default shifted in the move. In the Claude Messages API, `output_config.effort` controls thinking depth on Claude Opus 5.6, Claude Sonnet 5.6 and Claude Opus 5.5, and on those three it defaults to `medium`. Claude Opus 5 defaults to `high`. The bot never set the field, so it went from `high` to `medium` silently. Effort is the control to use here, since these three models always think and reject a thinking budget with a 400. Setting it explicitly brings back `high`:

```json
{
  "model": "claude-opus-5-6",
  "max_tokens": 16000,
  "output_config": {"effort": "high"},
  "messages": [{"role": "user", "content": "Review this diff for bugs."}]
}
```